A nonprofit's only developer reads the spending cap on the charity's Claude agent setup, sees "2500", and worries that every session may cost thousands of dollars.

The figure is in cents. In the `anthropic_beta_deployment` data source of the Anthropic Terraform provider (`anthropics/anthropic`, public beta), `budget.limit.max_list_cost` is the most list cost a Claude Managed Agents session may accrue. Its `amount` field is expressed in minor units of the currency, written as an integer decimal string with no leading zeros. For USD, "2500" is $25.00 and "50" is fifty cents, so her cap is twenty-five dollars per session. The field is a String rather than a number so that no float rounding is ever applied.

```hcl
output "cap_in_cents" {
  value = data.anthropic_beta_deployment.charity.budget.limit.max_list_cost.amount
}
```